**`team_name` (deprecated hook input field)**

`team_name` is an optional field in the JSON input that Claude Code passes to `TaskCreated` and `TaskCompleted` hooks. It holds a team name derived from the session:

```json
{
  "team_name": "session-a1b2c3d4"
}
```

The field is deprecated, and a future release of Claude Code will remove it. Hook scripts for task creation or task completion should therefore avoid depending on it.